A freelance designer records tutorial videos of himself coding with Claude Code. He wants the spinner and the assistant's label to match his channel's teal, the ordinary text a little softer, and the lettering on status badges easier to read.

Three tokens in a Claude Code custom theme cover these wishes. A custom theme is a JSON file in `~/.claude/themes/` whose `overrides` object maps token names to colors. The `claude` token is the primary brand accent, used for the spinner and the assistant label. The `text` token is the default foreground text. The `inverseText` token is for text drawn on top of a colored background, such as status badges.

```json
{
  "name": "Studio",
  "base": "dark",
  "overrides": {
    "claude": "#2dd4bf",
    "text": "#e5e7eb",
    "inverseText": "#111827"
  }
}
```

After saving it as `~/.claude/themes/studio.json`, he selects it with `/theme`.